**Two Claude Code settings where "off" wins**

Claude Code reads settings from four kinds of file: user settings in `~/.claude/settings.json`, project settings in `.claude/settings.json`, local settings in `.claude/settings.local.json`, and managed settings that an organization deploys. Two Boolean keys that may go in any of these files share an unusual property: a file that switches the feature off cannot be overruled by a file that tries to leave it on.

The first is `disableRemoteControl`, which defaults to `false`. When it is `true`, Claude Code closes all four ways into Remote Control: the `claude remote-control` command, the `--remote-control` flag, auto-start, and the toggle inside a session. An organization that wants per-device MDM enforcement places the key in managed settings. On Claude Code v2.1.339 or later, a `true` from any scope applies even when a higher scope says `false`. A `false` means only that Remote Control stays available unless some other settings source turns it off.

The second is `enableArtifact`, which governs the Artifact tool, the tool that publishes session output as a private web page on claude.ai. Its polarity is reversed, so `false` is the value that disables. It turns the tool off for every session the file applies to. Left unset, as it is by default, the tool follows the availability of the account.

```json
{
  "disableRemoteControl": true,
  "enableArtifact": false
}
```

Writing `"enableArtifact": true` in another file does not undo the second line of this example. Claude Code treats `true` exactly like an absent key, so it never overrides a `false` in a different file, the `CLAUDE_CODE_DISABLE_ARTIFACT` environment variable, or the organization's admin setting. Every settings file can turn the Artifact tool off, and none can turn it back on.